**Q: VSDK_SkeletonDemo is the most basic of the Zoom Video SDK Windows samples, right? I just want to see a session join work before anything else.**

A: Right. The samples guide in the Zoom plugin for Claude calls VSDK_SkeletonDemo the simplest starting point and puts it first in its recommended learning path. It holds the minimal code needed to join a session, and it demonstrates five things: initializing the SDK, authenticating with a JWT token, joining and leaving a session, running the Windows message loop, and a basic delegate implementation. The delegate is the listener object that the app registers with the SDK through `addListener`. Raw video and audio capture come later in the path, with VSDK_getRawVideo and VSDK_getRawAudio.